**Why the first block of a Claude API response may not hold the answer**

Code that takes the first content block of a Claude API response and treats it as the answer relies on position, and that position may be occupied by a thinking block rather than a text block. Selecting by kind avoids the problem. With the Anthropic Python library and `claude-haiku-5-5`, the Claude Cookbook's web page summarization recipe gathers its summary this way:

```python
response = client.messages.create(model=MODEL_NAME, max_tokens=2048, messages=messages)
summary = "".join(block.text for block in response.content if block.type == "text")
```

Thinking blocks are skipped by the filter on each block's type, `block.type == "text"`.